Ubuntu is the standard base at an architecture firm, so the image for its floor-plan measuring agent starts there. The Dockerfile lines that a colleague shared were written for Alpine and mention `/etc/terminfo` twice.

That path has to change. The `bash` of a self-hosted Claude Managed Agents worker reads a terminal description called `d/dumb`, and `TERMINFO` must name the directory that holds it. `/etc/terminfo` applies to Alpine with `bash` installed. On another base, such as Debian or Ubuntu, the directory is `/lib/terminfo` or `/usr/share/terminfo`, whichever holds `d/dumb`.

The developer looks in both, then writes the matching directory in two places. If the file is under `/lib/terminfo`, the lines read:

```dockerfile
ENV INPUTRC=/etc/inputrc TERMINFO=/lib/terminfo HISTFILE=/dev/null
RUN test -r /lib/terminfo/d/dumb
```

The `RUN test` line stops the build if the file is missing. Both lines belong before any `USER` line.